The beta Bedrock API reference is a page of the Claude Platform docs, at `platform.claude.com/docs/en/api/beta/bedrock`. Every endpoint it lists begins with the path prefix `/anthropic/v1/`. The endpoints cover seven kinds of object: agents, sessions, session events, session threads, memory stores, memories and memory versions. Three top-level collections sit directly under the prefix:

```
/anthropic/v1/agents
/anthropic/v1/sessions
/anthropic/v1/memory_stores
```